What comes first, the code or the setup? A Go developer building a fishing-report digest for a marina has settled on having Anthropic run the Claude API while charges go through Google Cloud Marketplace. That choice is Claude Models on Google Cloud (Anthropic managed), and she has an editor open with nothing provisioned yet.

Setup comes first. On Claude Models on Google Cloud (Anthropic managed), the route to a first request is to set up the account and then send the request. The guide at https://platform.claude.com/docs/en/build-with-claude/claude-models-on-google-cloud/anthropic-managed describes both steps.

The offering uses a new Anthropic organization for the Google Cloud project, and its request URLs on `claude.googleapis.com` include a workspace ID. In the Google Cloud console it appears as the option labeled **Anthropic managed**. With the account in place, her Go code creates the client with `googlecloud.NewClient()` and sends its first request using Google Cloud credentials.